**Where does the sandbox live when I build a Claude agent?**

*Is it always on Anthropic's side, or can it be mine?*

It depends on which way you build. Claude Managed Agents, the prebuilt agent harness on managed infrastructure, offers two sandbox options: a Linux container hosted by Anthropic, or a self-hosted sandbox. Choosing Managed Agents therefore doesn't tie you to Anthropic's container, since hosting the sandbox yourself is also supported. With the Messages API, which is direct access to Claude models, the arrangement is bring your own: you supply the sandbox, just as you write the tool loop and manage the conversation history.